The model is `claude-opus-5-6`, the SDK is current, and the JSON looks right, yet a staff-scheduling assistant gets a 400 error as soon as its developer lets Claude keep talking while a roster solver runs. His Claude API organization has HIPAA readiness enabled.

That setting explains the error. Async tools on the Claude Messages API aren't available to an organization with HIPAA readiness enabled, even on supported models (Claude Opus 4.8 and newer). Three things return a 400 error there: the wait tool, a running result (a `tool_result` with `status: "running"`), and a late result (any later result for the same call). In this organization he removes this entry from `tools`:

```json
{ "type": "wait_20261101", "name": "wait" }
```

He then answers the solver call once, with an ordinary result, after it finishes. Claude gets none of that turn's tool results until the slowest call returns.